A mobile developer named Chidi entered an API token through a one-time link yesterday. Today the token is gone and the link no longer works. Helen, who supports internal tools, is asked to find out what happened.

One explanation is that an organization owner turned the submission down. The Compliance API records this as `ccr_agent_proxy_provisioning_credential_rejected` in `GET /v1/compliance/activities`. It applies to credentials submitted through an agent proxy provisioning link, which lets a teammate add a credential to an agent proxy profile without being an owner. A rejection deletes the credential and its disabled rule, and revokes the link.

The `actor` on this activity is the owner. Helen finds Chidi in `submitted_by_user_id`, a tagged account ID such as `"user_01HX..."`. The remaining identifiers are `credential_id`, `link_id`, `profile_id` and `rule_id`, the last naming the deleted rule.